**Q: Can I just concatenate the streaming deltas from a Bedrock Managed Agents session and store that as the final message?**

Don't rely on that. In the Claude Managed Agents beta on Amazon Bedrock, `event_delta` events are incremental updates to an event still being streamed. They are best-effort and may stop early. The complete content arrives in the buffered event whose id equals the delta's `event_id`, so use deltas for display and keep the buffered event as the real message.

Handle the failure path as well. When a model request ends early because of an error or interrupt, no buffered event is produced, and the terminal `span.model_request_end` closes the preview. Deltas reach only connections that opt in via `event_deltas[]`, and they never appear in event history.